Sofia builds reports for an architecture firm. She wants her Rust program to show the label names that the organization uses for its Claude projects, and she is also hunting for a call that would add or rename a label name.

These label names are project tag keys. The Anthropic Rust SDK exposes them in the beta resource `client.beta().organization().apps().project_tag_keys()`, which has only two methods, both for reading.

`list(ProjectTagKeyListParams)` calls `GET /v1/organizations/apps/project_tag_keys` and returns `Page<BetaProjectTagKey>`, which suits Sofia's report. `retrieve(ProjectTagKeyRetrieveParams)` calls `GET /v1/organizations/apps/project_tag_keys/{project_tag_key_id}` and returns a single `BetaProjectTagKey` when she already knows the ID.

Her search for a write call will come up empty, because `project_tag_keys()` has no method to create, update or delete a key.